**Getting Agent Skills from an MCP server**

A client that wants to find workflow instructions on a Model Context Protocol (MCP) server and read their supporting files can do it through MCP resources, using an optional extension built for Agent Skills. The extension is in Beta, so protocol changes are still allowed, and whether it is bound for Stable or for the core specification remains unstated. Hosted in `modelcontextprotocol/ext-skills`, it is named Skills over MCP.